**Hashing the secret before it goes in the request**

When your back end starts a customer approval, the request holds a hash of its random secret, while the secret itself is stored on the back end. In Python, generate `state` and the secret (the PKCE code verifier) with `secrets`, then hash, encode and strip the padding:

```python
import base64
import hashlib
import secrets

state = secrets.token_urlsafe(32)
code_verifier = secrets.token_urlsafe(64)
digest = hashlib.sha256(code_verifier.encode()).digest()
code_challenge = base64.urlsafe_b64encode(digest).rstrip(b"=").decode()
```

The result is the `code_challenge` for Linked billing, a Claude Platform OAuth beta, and it is sent with `code_challenge_method` set to `S256`.